**Worked Example: A Pipeline Review with the Lightfield Plugin for Claude**

Lightfield is a CRM (customer relationship management system), and its plugin for Claude lets a user work with CRM data by writing plain-language requests. The illustrative session below pairs each request with the capability from the plugin's marketplace listing that it relies on.

**Step 1: Look up a record.** A salesperson asks Claude to find an account in Lightfield along with its contacts. Accounts and contacts are two of the six searchable data types; the others are opportunities, notes, tasks and lists.

**Step 2: Narrow the results.** The next request is for only those opportunities that match a chosen field value. According to the listing, records can be filtered by any field.

**Step 3: Check the deals.** The salesperson asks where those deals stand. Tracking deals through the pipeline is one of the plugin's listed uses.

**Step 4: Record the outcome.** After the review, the salesperson has Claude update one opportunity, create a note and create a follow-up task. Creating and updating are supported in addition to searching.

Every step happens inside the same conversation with Claude. The listing says the same of workspace management, which can also be done without leaving the conversation.

Five tools make up the plugin's tool set: `read_from_lightfield`, `write_to_lightfield`, `get_current_user`, `search_lightfield_api_docs` and `get_lightfield_api_details`. The salesperson's requests in this session are phrased in natural language throughout.